**What's the full list of Anthropic-run tools in the Swift package, and can I cap how often they're used?**

There are three in Claude for Foundation Models (beta, for Apple's OS 27 betas): `.webSearch`, `.webFetch` and `.codeExecution`. Called server tools, they execute on Anthropic's infrastructure inside one round trip, and the framework has nothing to call on the device. List the ones you want in `serverTools:` on `ClaudeLanguageModel`:

```swift
let model = ClaudeLanguageModel(
  name: .sonnet5,
  auth: auth,
  serverTools: [
    .webSearch(maxUses: 5),
    .codeExecution,
  ]
)
```

The cap is `maxUses`, an optional argument of the two web tools, `.webSearch` and `.webFetch`. Both also take an optional `domains` filter, written as either `.allowing([...])` or `.blocking([...])`.